After a 429 while deleting a project in claude.ai's new projects experience, a client should pause before it tries again, and it should back off when the same status keeps appearing. The exception is a response with `x-should-retry: false`, which ends the attempts. For Claude Enterprise organizations calling Delete project in the Compliance API, the shortest acceptable pause is the number of seconds given by `retry-after`.